A veterinary chain's stock-reconciliation app keeps a queue of requests from background workers that need a staff member's reply. Some entries linger after their worker has disappeared, and the developer wonders whether they still need answers.

They don't. The workers are threads of a workflow run, from dynamic workflows in Claude Managed Agents (beta, `managed-agents-2026-04-01`). The server archives each such thread no later than the end of its run. It may do so sooner, as soon as the thread returns its result or the run finishes with it. An archived thread has status `terminated`.

If a thread is still running or waiting on the client at that moment, the server stops it first, and any call from it that still waits on the client is void. The app should drop a thread's queued requests when its `session.thread_status_terminated` event arrives on the primary stream.